**I keep hitting Ctrl+B by accident in Claude Code, and I don't want anything running in the background at all. Is there an off switch?**

There is one, and it is an environment variable. Claude Code 2.1.4 (January 11, 2026) introduced `CLAUDE_CODE_DISABLE_BACKGROUND_TASKS`, which disables all background task functionality. That covered both routes into the background: the Ctrl+B shortcut that you keep pressing, and auto-backgrounding. Note how broad it is. The variable was added as a switch for all background task functionality, so it does more than remove the shortcut. Run `claude --version` to confirm that your installation is 2.1.4 or later.